A brewery's label-copy agent gets started in two ways: staff launch it by hand in the Claude Console, and a server launches it with a workspace key. The developer groups the usage report by member and finds only the hand-launched runs attributed to anyone.

In the usage report from the legacy Usage and Cost API, the account for a Claude Managed Agents (beta) session depends on how the session started.

* `account_id` is the ID of the member who started it. It covers sessions started in the Console or with a personal key scoped to a single workspace.
* `service_account_id` is the ID of an Anthropic-managed service account (`svac_...`). It covers sessions started with a workspace key or by a deployment, and for this usage `api_key_id` and `account_id` are `null`.

Grouping the report by `service_account_id` reveals where the server's runs are reported.